Between activating an Amazon S3 bucket and attaching it to its first workspace, a change of default encryption key has a consequence: the Admin API attach request is refused. The earlier activation doesn't carry the bucket through, because Anthropic repeats its check at attach when no workspace uses the bucket yet. This behavior belongs to customer-owned storage in Enterprise Frontier Safeguards, which is in beta.